An antibody engineer trying out a binder-design pipeline wonders whether its computational test recognises an approved drug, and whether a two-chain antibody can be entered as one sequence.

In the binder-gauntlet skill from anthropics/life-sciences, the reference panel for human PD-L1 includes a control labelled "positive the screen is known to see". It is the Fv, the paired variable domains, of an approved anti-PD-L1 antibody, built as a single chain in the order VH–linker–VL. The parts come from the heavy and light chains of PDB 5GRJ, which the sample's script fetches as `controls/5GRJ.cif`.

Two cautions come with it. The single chain is a construction, and the screen does not see every approved antibody. The skill's `backtests.md` §1 explains how and why the construction is made and says which approved antibodies the screen does not see, so the engineer should read it before drawing conclusions about antibodies generally.